**New to this. What's the order of steps to get Zoom Contact Center chat or video opening inside our customers' mobile app?**

The Zoom plugin, a partner-built plugin in Anthropic's knowledge-work-plugins repository, has a scenario for mobile chat and video with the native Zoom Contact Center SDK. Its goal is a customer mobile app that can launch chat or video and recover from interruptions. Getting to launch takes three steps. Initialize the SDK context during app startup. Next, build a `ZoomCCItem` for the channel, chat or video. Then initialize the service, attach the delegates or listeners, and launch the UI. The SDK context is the piece set up at startup, ahead of the item and the service.